**Questions from a team lead rolling out the Claude Security plugin**

*We already use Code Review and the security guidance plugin. Is this the same thing?*
No. Code Review reviews pull requests, and the security guidance plugin reviews code as Claude writes it. The Claude Security plugin is a distinct tool that scans a codebase for vulnerabilities in a Claude Code session.

*Will it monitor our repositories for us?*
A managed service that monitors repositories is the role of the Claude Security product, which is available on the Enterprise plan. That product is also the choice for running scans on Claude Mythos.

*We reach Claude through a third-party provider. What should we prepare?*
Look at the `sonnet` alias, which a few of the scan's supporting steps use. A third-party provider can resolve it to a version that differs from the one on the Anthropic API. When your account can't use that version, pin your model versions, `ANTHROPIC_DEFAULT_SONNET_MODEL` included.

*What happens if a model's safeguards flag a request during a scan?*
Automatic model fallback re-runs it. The exception concerns Amazon Bedrock, Google Cloud's Agent Platform, and Microsoft Foundry, where the request can finish with a refusal message, depending on the setup of your deployment.

*Do developers need to update the plugin by hand?*
Claude Code handles updates automatically unless auto-update is turned off. Anyone whose command or option fails should verify that the plugin is at version 0.13.1 or later.

*How does someone remove it?*
Through the `/plugin` menu in Claude Code, or from a terminal with `claude plugin uninstall claude-security`.